**Service account endpoints can lag behind creation**

The Admin API's service account endpoints, `client.beta.organization.service_accounts` in the Anthropic Python SDK (`anthropic>=1.1.0`, `org:admin` OAuth credential), don't always reflect new objects right away. Something created a few seconds earlier can briefly return 404 or be absent from a list. When a call references an object you just created, retry on 404, which the SDK raises as `anthropic.NotFoundError`.

```python
import time
import anthropic

def retry_on_not_found(call, attempts: int = 6, delay: float = 5.0):
    for attempt in range(attempts):
        try:
            return call()
        except anthropic.NotFoundError:
            if attempt == attempts - 1:
                raise
            time.sleep(delay)
```